**Knowing what customers are looking at**

Helping a customer depends on recognizing the page or message that the customer has seen. For an app with Linked billing, a feature of Claude Platform OAuth, two such things to learn are the emails that customers see and a page known as the approval page. Because Claude Platform OAuth is prerelease software offered as a Beta Service, its behavior is subject to change, as are its endpoints and parameters, and it might not be appropriate for use in production.